A developer-side confirmation step is the check to retain after adding a persistence prompt to Claude Fable 5.2. Persistence prompts, such as Anthropic's "Finishing work" system prompt text, tell the model to keep working instead of pausing to check in, and as a result the model asks for permission less often. The application should therefore keep its own gate for actions that are risky or can't be reversed. That holds even though the "Finishing work" wording itself says it doesn't override the need for confirmation on risky or destructive actions.